**The Mintlify plugin for Claude**

Mintlify is a platform for building documentation sites, and the Mintlify plugin, listed in the Claude plugin marketplace on claude.com, equips Claude to work on such sites. Its listing names three broad jobs. The plugin converts non-markdown files into properly formatted MDX pages, MDX being the format in which it writes pages. It adds and modifies content with correct use of Mintlify's components. It also automates documentation updates.

Two things support this work: knowledge of the platform and access to the user's project.

The knowledge comes from reference material that is part of the plugin. According to the listing, this material covers every Mintlify component, every navigation pattern and every configuration setting. Claude draws component syntax and configuration options from it, so a page that uses a Mintlify component can be written from the reference.

The access comes through Mintlify's MCP (Model Context Protocol) server. Through that server, Claude can read the content of a user's Mintlify project and edit it directly.

A conversion task shows how the two parts meet. When a user has a non-markdown file that belongs in the documentation, the reference material supplies the component syntax for the new MDX page, and the MCP server gives Claude the ability to read existing project content and make the edit in the project itself.